# Review: an Admin API plan for swapping an EFS bucket

A team on Enterprise Frontier Safeguards (EFS, in beta) wants to move a workspace from one customer-owned Amazon S3 bucket to another with the Admin API. The old bucket holds the workspace's Sealed Safety Data, and `transcripts_storage` names it too.

## The proposed plan

1. Detach the old bucket from the workspace.
2. Register and activate the new bucket.
3. Send the attach request with the new bucket's ID.
4. Update `transcripts_storage` in a later request.
5. Delete the old bucket's IAM roles when the first object appears in the new bucket.

## Comments

**Step 1: drop it.** Taking the old bucket off first can send new Sealed Safety Data to Anthropic-managed storage. Switch directly to the new bucket.

**Steps 2 and 3: correct.** Register, activate, then attach using the new ID.

**Step 4: merge it into step 3.** Because `transcripts_storage` names the old bucket, set it to the new bucket's ID in the attach request itself.

**Step 5: the trigger is wrong.** An object in the new bucket doesn't prove that the move is complete. The change takes time, and the old bucket can still receive new Sealed Safety Data, which you can lose if the bucket or Anthropic's access disappears early. When no workspace uses the old bucket, it shows as **Draining** under **Storage destinations**, and both must stay during that status. Deleting the storage destination ends **Draining**. The roles go only after that delete finishes, or when your Anthropic account team says so.

## The revised plan

1. Register and activate the new bucket.
2. Send one attach request that also updates `transcripts_storage`.
3. Keep the old bucket and its roles while it drains.